An engineering lead needs incoming customer messages sorted by topic. One option is to assign his data scientists to train a custom sorter, and he wants a sense of what that effort buys before he commits them.

Kodif, a customer support automation company, tried the traditional machine learning route in its early experiments and found its limits. In one case reported in Anthropic's Kodif case study, two PhD data scientists spent a month building a ticket classification system, which is software that assigns support tickets to categories. Claude could match or exceed that system with minimal engineering effort.

The comparison covers one case at one company, and the case study gives no accuracy scores for it. After evaluating multiple AI models, Kodif selected Claude in Amazon Bedrock, and CEO Chyngyz Dzhumanazarov said that Claude 3.5 Sonnet delivered the best accuracy.